Three parse failures in a row on the same turn should end a Python manual streaming tool loop, while three failures scattered between successful turns should not. The Claude API pattern gets this by counting each `ValueError` for unparseable tool JSON, re-raising when the count passes 2, and zeroing the count whenever a turn streams successfully. An API error is a different kind of exception and is never counted or caught here. The counter is named `json_retries`.

```python
    try:
        ...  # stream the turn and read stream.get_final_message()
        json_retries = 0  # the cap is on consecutive failures of one turn
    except ValueError:
        json_retries += 1
        if json_retries > 2:
            raise
        continue
```